**Long-running MCP tool calls in forks, subagents and cloud setups**

Long-running tool calls, known as MCP tasks, reached further in Claude Code on December 14, 2026. Version 2.1.347 added them in forks, in subagents within VS Code and Claude Desktop, and in those two apps on Bedrock, Vertex and Foundry. Anyone who would rather not have MCP tasks can switch them off with one variable:

```
CLAUDE_CODE_DISABLE_MCP_TASKS=1
```